**`client.beta().user_profiles().action_urls()` in the Anthropic Rust SDK**

`client.beta().user_profiles().action_urls()` is a beta client in the Anthropic Rust SDK with exactly one method, `create`. That method takes an `ActionUrlCreateParams` value and sends `POST /v1/user_profiles/{user_profile_id}/action_urls`, which creates an action URL for the user profile named in the path. Awaiting the call returns a `BetaUserProfileActionUrl`.

```rust
// params: ActionUrlCreateParams
client.beta().user_profiles().action_urls().create(params).await
// returns BetaUserProfileActionUrl
```